# Footnotes for a quarterly Claude Enterprise usage report

The Q4 2026 report draws on the Claude Enterprise Analytics API. These notes accompany its tables.

**¹ Web searches per user.** Figures come from the top-level `web_search_count` of List User Activity. A fix announced live on November 23, 2026 added searches from search tools that the field had not counted, most of them from Chat and Cowork unified. It applied to November 17, 2026 (UTC) and later, so we pulled those days again. Days through November 16 keep the old undercount, and comparisons across that boundary mix two counting methods.

**² Messages per user within a project.** This table uses List User Activity filtered by `project_id`. Under the project fix scheduled for November 24, 2026, covering data from November 20 (UTC), the filtered view can show a higher `message_count` and `distinct_conversation_count`, a later `last_activity_date`, and more users.

**³ Why table 2 can exceed table 4.** Table 4 uses the same endpoint with no filter. There, some project chat messages are counted in `chat_cowork_unified_metrics.sessions.message_count`. A user's chat `message_count` can therefore be larger for one project than in the unfiltered view, which isn't an arithmetic mistake.

**⁴ Two project tables.** From November 30, 2026, daily usage of the new projects experience (in beta for Claude Enterprise organizations) was reported at `GET /v1/organizations/analytics/projects`. The classic project usage endpoint covered classic projects alone. The report shows one table per endpoint, and a reader who wants the whole picture of project use needs both.